**Q: The cache-clearing script printed "NOT cleared" for my Claude for Office add-in. I assume it's stuck somewhere deeper and I need to wipe the whole folder now?**

Don't. When a `clear-addin-cache` script from the claude-for-msft-365-install plugin says **NOT cleared** and exits non-zero, the ID you passed matched nothing. That means a typo or an add-in that was already removed, and it should not be read as success. Run the script again with no arguments, which lists every registered add-in, and copy the ID from that list:

```bash
./scripts/clear-addin-cache.sh
```

The plugin's `debug` command specifically says not to escalate to a folder-wide wipe on the strength of a miss like this.